A partner at an accounting practice is skeptical of AI announcements. She would give more weight to the opinion of someone who has actually shipped AI to professionals whose work carries high stakes.

One such opinion comes from Joel Hron, CTO at Thomson Reuters, who has spent years putting AI inside products trusted by lawyers and accountants. Hron considers Claude Fable 5 a critical evolution in what is possible with AI for knowledge work. The judgment is his own, and it concerns that specific model. His reasons are laid out in "Working at the frontier: How Thomson Reuters builds AI for high-stakes professional work," which the Claude Resources page lists under Law. For the partner, his background is the relevant part, since accountants are among the people who rely on those products.